Order Management for Etsy, a plugin in the Claude marketplace, includes six skills: add-tracking, check-personalization, month-summary, orders-to-ship, packing-list and where-is-my-order. Each skill covers one part of an Etsy seller's order work and has a description of when it should be used. The plugin also includes a connector named Makebox.